An organization on the Claude API has 1,550 hours per month of free execution time, after which each container costs $0.05 USD for every additional hour. A 5-minute minimum applies to execution time, and this meter is kept apart from token usage. These terms describe how the code execution tool is billed in requests that include neither the web search tool (`web_search_20260209` or later) nor the web fetch tool (`web_fetch_20260209` or later).